A Claude Code mod that needs to show words inside the prompt box without altering what the user sends can, from version 2.1.300, use the prompt decoration `virtualText`; whatever it draws stays out of both the draft and the submitted prompt. Right-to-left text got support in the same release. To make rows read in that direction and align flush right, on Windows and in VS Code's terminal, a mod sets the `dir` prop on its `Text`.